**After installing the offline Claude Desktop package on a shared Ubuntu machine, is there any per-user setup for tasks? I figured logging out and back in would pick up any group change.**

There is one step per user, and it needs a restart. Tasks in Claude Desktop on third-party (3P) on Linux need access to the device's virtualization, so add each person who uses the device to the `kvm` group:

```bash
sudo usermod -aG kvm <username>
```

Replace `<username>` with the person's account name, and run the command once for every user. Then restart the device. Logging out and back in isn't always enough for the change, so don't rely on it in place of the restart.